**Q: Prerequisites for the Sentry triage quickstart?**

The Sentry triage quickstart for Claude Managed Agents (`managed-agents/sentry` in anthropics/claude-quickstarts) needs the following:

- Claude Code
- uv
- the `ant` CLI, version 2.0 or later
- `jq`
- Anthropic authentication, either by running `ant auth login` once or by putting `ANTHROPIC_API_KEY` in `.env`
- a Sentry account with access to the organization and project you want triaged

The `ant` CLI installs through Homebrew, and login is a single command:

```bash
brew install anthropics/tap/ant
ant auth login
```

With those in place, the guided setup starts from the `managed-agents/sentry` directory with `./start.sh`.